Developers who already write some code and work comfortably in a terminal, but are new to Claude Code, have an introductory session aimed at them. It asks for no background in AI, and participants are invited to come with a codebase that matters to them. The format is hands-on, and the session can be watched on demand. Anthropic lists this webinar under the title "Claude Code in an Hour: A Developer's Intro".